# How to Report a Vulnerability in the `ant` CLI

`ant` is the official command-line interface (CLI) for the Claude Platform. Its code lives in the anthropics/anthropic-cli repository on GitHub, and the repository's security policy, the file SECURITY.md, explains where a security finding should go. The steps below follow that policy.

**1. Know who is responsible.** The policy names Anthropic as the maintainer of the software. Anthropic states there that the security of its systems and user data is its top priority.

**2. Read the bounty guidelines.** SECURITY.md does not list the rules of Anthropic's Bug Bounty Program itself. It says that the guidelines are defined on Anthropic's HackerOne program page:

```
https://hackerone.com/anthropic
```

**3. Validate the finding.** Anthropic's request for reports concerns any "validated vulnerability in this functionality," so a researcher should confirm the issue before submitting it.

**4. Submit through HackerOne.** Anthropic manages its security program on HackerOne and asks that the report be filed with HackerOne's submission form. The policy links to the form at this address:

```
https://hackerone.com/4f1f16ba-10d3-4d09-9ecc-c721aad90f24/embedded_submissions/new
```

The two addresses do different jobs. The first holds the Bug Bounty Program Guidelines, and the second is where a report is actually filed.

Throughout, the policy has a particular kind of work in mind. Anthropic says that it appreciates security researchers who act in good faith when they identify potential vulnerabilities and report them.